**Keeping tool output small on your own server**

Custom tool results that contain long text are cut on a self-hosted Claude Managed Agents server, and no warning tells you that it happened. Limit each result to what the agent needs. Documents and search results carry a different risk: when they're large, they can end the session. Size them so that they fit within the model's context window.